**Q: Are there Claude models on Microsoft Foundry where data gets retained for 30 days even though the subscription has zero data retention?**

That can be the case with the group that Anthropic calls Covered Models. These models require 30-day data retention unless you qualify to use them with zero data retention. Having legacy zero data retention (Legacy ZDR) enabled on your Azure subscription doesn't settle whether you qualify, so ask your Anthropic account team even if the subscription already has it.

If you end up using Covered Models on Microsoft Foundry with 30-day retention, follow the support article "Data retention practices for Covered Models" at https://support.claude.com/en/articles/15425996-data-retention-practices-for-covered-models. The Claude Console steps for these models aren't the ones to use on Foundry.